The `settings` array in the Compliance API's effective organization settings response is a list of typed rows, each with `name`, `type` and `value`. The `type` field is `boolean`, `integer`, `string_list`, `provisioning_mode` or `data_retention`, and it tells you the shape of `value`. For example, `content_redaction_enabled` is a `boolean`, and `ip_allowlist_ip_ranges` is a `string_list` such as `["10.0.0.0/8", "203.0.113.0/24"]`. A `data_retention` row looks like this:

```json
{
  "name": "data_retention_periods",
  "type": "data_retention",
  "value": {
    "chat": {"type": "fixed", "timescale": "day", "duration": 90}
  }
}
```